**`ANTHROPIC_AUTH_TOKEN` for customer-owned storage**

`ANTHROPIC_AUTH_TOKEN` is the environment variable that gives an Anthropic SDK the access token for Admin API calls that configure customer-owned storage in Enterprise Frontier Safeguards (beta). Set it to a token with the `org:admin` scope. Also unset `ANTHROPIC_API_KEY`: with both variables present, the SDK sends the API key rather than the token. The rule is the same in Python, TypeScript, C#, Go, Java, PHP, Ruby and Rust.